**`has_condition`, `injects_credential` and `path_pattern_count`**

These three fields describe a new Claude Code agent proxy rule on the Compliance API activity `ccr_agent_proxy_rule_created`, returned by `GET /v1/compliance/activities`. `has_condition` is a boolean showing whether a custom condition expression narrows the matched requests beyond host name patterns, ports, methods and paths. `injects_credential` is a boolean showing whether the rule adds a managed credential to the requests it allows. `path_pattern_count` is the number of request path patterns (prefixes or regular expressions) that narrow the rule, and it is 0 when the rule matches every path.